**When the campaign-first page calls `show()`**

Timing the call to `window.zoomCampaignSdk.show()` is a matter of placing it inside an event handler rather than at the top level of the script. The Virtual Agent Campaign-First Pattern, recommended by the partner-built Zoom plugin in the anthropics/knowledge-work-plugins repository, does it this way:

```javascript
window.addEventListener('zoomCampaignSdk:ready', () => {
  window.zoomCampaignSdk.show();
});
```

As a result, `show()` runs once the window receives the event named `zoomCampaignSdk:ready`.